**A full context that `/compact` won't summarize**

Imagine pasting one very large block of text into a new Claude Code conversation, filling the context, and then running `/compact` to reduce the context size. The conversation is long in content but short in turns, and summarizing needs enough turns to work with. In that case Claude Code can answer with this message:

```
Not enough messages to compact.
```